Local edits to a plugin's files aren't overwritten in Cowork without notice. Cowork notices that the files have changed and shows a warning ahead of any update that would replace your work. The updates in question are the ones Cowork finds through its plugin update check, which looks at the marketplace the plugin originally came from.